**Q: I set my Claude Agent SDK app to the `"default"` permission mode, expecting approval prompts to appear. Instead some tool calls just get denied. What did I miss?**

Most likely the callback. In `"default"` mode, a tool call that needs approval and isn't covered by an allow rule triggers your `canUseTool` callback, the function through which your application approves tool use. If you supplied no callback, the call is denied.

This mode is built for interactive applications, and the intended setup pairs it with a tool approval callback that surfaces approval prompts to your user. Provide `canUseTool`, or cover the calls you trust with allow rules such as `"Bash(npm test)"`. The option is `permission_mode` in Python and `permissionMode` in TypeScript.